`api.anthropic.com` is the host to confirm when designing an iOS or macOS app that will reach Claude with no API key in its build. Only apps whose requests are addressed to the Claude API at that host can use the device-based method in which Apple verifies the installation and Anthropic issues a token. That method is App Attest, and it is unavailable for requests directed to any other destination.